An amateur football league has a 300KB rulebook-and-history text that its fixtures agent should be able to consult in every run, and the developer intends to load it as one document.

It won't fit that way. In a Claude Managed Agents memory store (public beta), a collection of text documents that persists across sessions, each memory is one text file addressed by `path` and capped at 100KB. Many small files are preferred over a few large ones, so the text should be split by topic, with a descriptive path for each piece. In Python:

```python
client.beta.memory_stores.memories.create(
    store.id,
    path="/substitution_rules.md",
    content="Each team may make five substitutions per match...",
)
```

Further calls create `/postponements.md`, `/past_champions.md` and so on. Every piece needs its own path, because creating a memory where one already exists returns `409` with `memory_path_conflict_error`.